**Turning off Claude Approvals at different scopes**

Claude Approvals, which checks who has to approve GitHub pull requests, can be turned off for the whole Claude organization, for one GitHub organization, or for a single repository when that repository's **Edit** dialog shows **Claude Approvals**. It's also possible to disable the organization policy or to select a different config repository, the place where the organization's rules are set. All of these actions are open to someone with an Owner role in the Claude organization.